Uninstalling the Claude app from a Slack workspace removes it from Slack and deletes the workspace's Claude data on Anthropic's side. The deletion is the same as when the workspace is disconnected from the Claude console. Content Claude posted in Slack, such as messages, canvases and files, stays there under the workspace's own retention settings. One Claude Tag exception applies on Slack Enterprise Grid: if the Grid is connected to Claude and an org-wide installation also includes the workspace, Claude keeps working there and the data might not be deleted.